**Token counting needs the conversation's own `passthrough` ID**

Token counting requests on the Claude API accept the same attribution header as Messages requests:

```text
anthropic-user-profile-id: uprof_011CZkZCu8hGbp5mYRQgUmz9
```

For a conversation run under a `passthrough` user profile, the type used for a company that buys API access from you, include that profile's ID when counting. After a switch between that ID and another ID or no ID, the count can leave out the conversation's earlier thinking blocks.